Before adding slide generation to a school district's newsletter tool, a Go engineer budgets a day to rewrite every Claude call with the beta types, expecting that loading skills and reusing a workspace live only there.

No rewrite is needed. Both features use the `Container` field, a union named `anthropic.MessageCreateParamsContainerUnion` in the Anthropic Go SDK, and neither of its variants is beta. `OfContainers` loads Agent Skills such as `pptx`. `OfString` sends back a bare container id when no skills are in use. Each one belongs in plain `anthropic.MessageNewParams` on `client.Messages.New`:

```go
response, err := client.Messages.New(ctx, anthropic.MessageNewParams{
    Model:     "claude-opus-5-6",
    MaxTokens: 16000,
    Container: anthropic.MessageCreateParamsContainerUnion{
        OfContainers: &anthropic.ContainerParams{Skills: skills},
    },
    Tools: []anthropic.ToolUnionParam{
        {OfCodeExecutionTool20260521: &anthropic.CodeExecutionTool20260521Param{}},
    },
    Messages: messages,
})
```

Here `skills` is a `[]anthropic.SkillParams` and `messages` is the conversation. The code execution tool is present because skills require one, and `CodeExecutionTool20260521Param` is non-beta as well.